**Some Managed Agents snippets pass `agent: agent.id` when starting a session and others pass a whole object. Is one of them out of date?**

Neither is stale. In the TypeScript SDK, `client.beta.sessions.create` takes the agent in either form: a plain ID string, or an object that names the agent's version as well. Both go alongside `environment_id`.

```typescript
// Plain ID
await client.beta.sessions.create({
  agent: agent.id,
  environment_id: environment.id,
  async_tools: { type: "enabled" },
});

// ID plus version
await client.beta.sessions.create({
  agent: { type: "agent", id: agent.id, version: agent.version },
  environment_id: environment.id,
  async_tools: { type: "enabled" },
});
```

Agents in Claude Managed Agents are reusable and versioned, and the object form is the one that states a version explicitly. With either form the agent has to exist already, so call `client.beta.agents.create` during setup, store the ID, and keep that call out of the request path.